**When a path-scoped rule loads in Claude Code**

A path-scoped rule is a file in `.claude/rules/` whose YAML frontmatter has a `paths` field listing glob patterns. Claude Code brings such a rule into context when Claude uses the Read, Write, or Edit tool on a file that matches one of those patterns. Viewing a matching file through Bash triggers it as well, provided the command counts as a read. Running `cat` or `head` on a single file is an example of a command that qualifies.